An orchard's irrigation agent once opened every valve at midday. The next release retires that tool, adds a stricter watering rule, and polishes some wording. Several week-long conversations are still active.

For Claude models with preserved thinking, such as Claude Opus 5.5, the revised `system` and `tools` go to new conversations only. Changes made for safety should reach running conversations too, by appending to them. The retired tool gets a system message holding a `tool_removal` block, sent with the applicable beta header. On a model that accepts system messages, the rule gets its own message after the newest user message:

```json
{
  "role": "system",
  "content": "Never open more than two valves at once."
}
```

A system message does not guarantee that Claude obeys it, so the code that runs the tools should enforce the valve limit as well.